"This export is over the import limit of 20 GB or 5,000,000 files" is a message that Claude Desktop on third-party (3P) can show while a user exports data for a new device. If the dialog has a **Shorten date range** option, the user clicks it, picks a shorter range, and clicks **Export**. A user who needs every session moved should ask an administrator to copy the data, meaning the application-data directory and related folders, to the new device.